**Where did Chat and Cowork go?**

*I remember that in Claude Desktop you have to pick Chat or Cowork before typing anything. On my agency's Claude for Government setup I only see a single box. Am I missing a setting?*

What you remember is how earlier versions worked. Before version 4, Claude Desktop had you choose between Chat, meant for questions, and Cowork, meant for work in your folders. In version 4 or later, the home screen has one message box and no choice to make, so you simply type what you need there. To work in a folder, which not everyone has access to, use **Project or folder** under the message box.